Architects at a renovation firm upload floor-plan documents for Claude to work with. A nightly inventory script needs to see what has been uploaded, and its author is deciding how little access the script can run on.

Claude Platform on AWS guards the Files routes with four AWS IAM actions in the `aws-external-anthropic` namespace:

```text
POST   /v1/files               CreateFile
GET    /v1/files               ListFiles
GET    /v1/files/{id}          GetFile
GET    /v1/files/{id}/content  GetFile
DELETE /v1/files/{id}          DeleteFile
```

If the list is all that the script reads, `ListFiles` is enough. `GetFile` goes further than it may appear: it authorizes the metadata route and the content route together, so granting it also allows downloading the file bytes. A principal with read-only access can likewise download files, not just list them. All four actions appear in CloudTrail as Data events (high-volume data-plane operations).